**Isn't organization scope the safe default when replacing a legacy Claude workspace key? That way the new key can reach whatever it needs.**

The default runs the other way. Scope the new personal or service account key to the workspace the old key belonged to, and choose organization scope only if the integration needs more than one workspace. The legacy key worked only in the workspace where it was created, so that scope matches what the integration already had.

Scope also changes your requests. With a key scoped to one workspace, they can leave out the `anthropic-workspace-id` header. With a key scoped to the organization, every Claude API request must name a workspace in that header.

If the replacement is a service account key, ask an organization admin to create it.